**Q: Our admin controls plugins and hasn't approved the Sales plugin for Claude Cowork. I assume that means I can't do call theme analysis yet?**

You can go ahead. The workflow that turns call transcripts into a themes brief needs nothing from the Sales plugin, so if your admin manages plugins and it isn't available yet, skip it. Put the transcripts in a folder, point Cowork at that folder and ask for the themes in a plain prompt.

The plugin is an optional head start. It bundles 8 skills covering account research, call prep, pipeline review and account health. One of them, /call-summary, is already structured to roll a batch of transcripts up into named themes with counts and quotes.